Diego, a junior developer on a Team plan, wants quicker Claude Code replies and gets a message saying that he needs credits. He has no billing access and isn't sure whom to ask.

The message, "Fast mode requires usage credits", comes from `/fast`. Fast mode is Claude Code's faster, higher-cost setting, and subscription plans need usage credits, which allow billing beyond included usage, turned on first. The step depends on the plan.

On Team and Enterprise, a member without billing access runs `/usage-credits`, which sends the organization's admins a request. That is Diego's move. A member with billing access then turns credits on for the organization at **Organization settings > Usage**.

On Pro, Max and Ultra, you do it yourself in the **Usage credits** section of **Settings > Usage** on claude.ai, and `/usage-credits` opens that page.